**Who can list, edit or disable standing work in an On-Call Kit channel?**

Anyone in the channel can, and the openness is intentional. To see what is installed, a channel member asks "what routines are set up here?" To change one, the member describes the edit. To switch one off, the member names it and asks for it to be disabled. Each of these happens in the channel where Claude works. This is how the On-Call Kit (GitHub repository anthropics/oncall-kit) handles its routines, under "Managing these" in `templates/routines.md`.